An operations analyst is drawing a process map of how her plant's quotes get produced and needs to know which part of the tooling is responsible for each stage.

In the Claude for Manufacturing plugin, the `rfq-to-quote` skill is Chain 1, a sequence of twelve steps that links three member skills and one step of its own:

`customer-inquiry-intake` → `data-consolidate` → design step → `quote-build`

Steps 1 to 5 belong to `customer-inquiry-intake`. Step 6 is `data-consolidate`, including its backflush check. Step 7, the design step, is run by `rfq-to-quote` itself. Steps 9 to 11 are `quote-build`, used together with its reference file `../quote-build/reference/hours-ladder.md`, and they end in that skill's two delimited documents. On her map, each member step produces whatever its member skill produces.